**Q: I'm using the dcf-model skill from Anthropic's financial-services repo. Is there anything in there for when my model breaks?**

Yes. In the GitHub repository anthropics/financial-services, the dcf-model skill of the model-builder agent plugin ships a file called TROUBLESHOOTING.md, titled "DCF Model Troubleshooting Guide". It lives at `plugins/agent-plugins/model-builder/skills/dcf-model/TROUBLESHOOTING.md`. The guide names three situations in which to read it: when recalc.py shows errors, when the valuation results seem unreasonable, or when the case selector (the cell that switches between scenarios) is not working properly. Its contents follow those three triggers, with entries for spreadsheet error values (#REF!, #DIV/0! and #VALUE!), for implied prices that are far too high or far too low, and for a consolidation column that does not update.